**`vault_credential.refresh_failed` just hit my endpoint. Meaning?**

One of your `mcp_oauth` credentials, held in a Claude Managed Agents vault, cannot be refreshed. This webhook event has two triggers: the refresh token is invalid, or the OAuth server returned an irrecoverable error. It applies to the `mcp_oauth` credential type. Like other Managed Agents webhook events, the delivery holds the event `type` and `id` and not the full credential object, so fetch the credential directly with a `GET` call to see which one is affected. Managed Agents webhooks are in beta on the Claude API and Claude Platform on AWS, under the header `managed-agents-2026-04-01`.